Adaptive thinking and manual extended thinking behave differently when a Claude API request obliges the model to call a tool. With adaptive thinking, the request works on any model that permits the obligation. With `thinking: {type: "enabled"}`, the manual mode, it returns an error. Neither mode helps on Claude Opus 5.6, Opus 5.5, Sonnet 5.6, Sonnet 5.5, Fable 5.2, Fable 5.1, Mythos 5.2 or Mythos 5.1, which always give a 400. The obligation in question is forced tool use, via `tool_choice` type `any` or `tool`.